Reading through the instructions given to a research assistant, a UX writer notices that section titles, grids of data and code blocks are forbidden. She assumes that the chat window must garble them.

The reason is about voice. In the Chat SDK × Claude Managed Agents quickstart from anthropics/claude-quickstarts, the research analyst's system prompt bans headings, tables and code fences, although none of them would break. Replies are posted as standard markdown, and the web page renders them with `react-markdown` in `web/app.tsx`.

The ban exists because the output appears in a chat bubble, and the quickstart wants the analyst to "read like a colleague texting, not a report generator." The writer can treat the rule as a style decision for a conversational surface instead of a workaround for a rendering limit.